Biomni, the biomedical research agent that runs on Claude, designs wet-lab experiments as well as analyzing data. Anthropic's customer case study reports that cloning experiments designed by Biomni went through blind testing and were validated as equivalent to the work of an expert with 5+ years of experience. The result is listed among Biomni's key results with Claude.